A developer of a podcast-hosting dashboard wants an agent to pull down the company's private repository and push its fixes back. She needs somewhere to put her GitHub credential. Later, while reading the API response to confirm it was set, she notices that the value is absent.

Claude Managed Agents (beta) takes the credential in the optional `authorization_token` field of a `github_repository` session resource. That single token is used both to clone the repository and to push to it. With the Python SDK:

```python
session = client.beta.sessions.create(
    agent=agent.id,
    environment_id=environment.id,
    resources=[
        {
            "type": "github_repository",
            "url": "https://github.com/org/repo",
            "authorization_token": "ghp_your_github_token",
        },
    ],
)
```

The absent value is expected: the token is not echoed in API responses, so she cannot read it back from them. Java and PHP name the field `authorizationToken`, while C# and Go use `AuthorizationToken`.